**I'm building a custom worker on the Environments Work endpoints for self-hosted Claude Managed Agents. It just polls and runs tools, so what else could it need?**

Polling and running tools covers only part of the job. A custom worker in this beta has to do what the SDK workers do for each work item it claims from the queue. That includes acknowledging the work item, sending heartbeats, and downloading the agent's skills. When the work is over, the worker also stops the item.

That list isn't exhaustive. For the complete behavior, read the worker source in the Python, TypeScript, or Go SDK, such as `src/anthropic/lib/environments` in the Python SDK repository, and match it in your implementation.